**Green logs, but has anyone tried it?**

A farming cooperative's developer has just rolled out a config edit to the connection between Claude and the grain-price tool. The pods are Ready and the logs look clean. She wonders whether anything remains before she tells the members that it is finished.

One step is left. After a change is applied to an MCP tunnel in Claude Enterprise, the tunnel is tested with a tool call, which here means having Claude call the grain-price tool. This follows a deployment by any method: Helm, Argo CD, `kubectl apply` or Docker Compose.

There is one exception. The test at this point is skipped when the deployment was a step inside another procedure, for example an upgrade to a new release that sent her to the deployment steps. Her edit was a standalone change, so she makes the call.